Who secures a Claude Managed Agents session whose tools execute on your own hosts? Neither side does it alone. With self-hosted sandboxes (beta), tool execution, files, and network egress stay in your infrastructure, yet Claude runs on Anthropic's side and tool inputs and outputs still flow there. Security for these environments is divided between you and Anthropic under what is called a shared responsibility model.